# Reference table: `bedrock` and `bedrock_mantle` in the Claude API Rust SDK

Cloud platforms in the `anthropic` crate follow one layout. Every supported platform is switched on by a Cargo feature and has a client of its own under `anthropic::platforms`. Amazon Bedrock has two modules there, and they differ on the points below.

| | `bedrock` | `bedrock_mantle` |
|---|---|---|
| Claude Opus 5.6 (on `bedrock-runtime` only) | Use this module | Not this module |
| `anthropic-version` for Claude 4.6 and earlier | `"bedrock-2023-05-31"` | `"2023-06-01"` |
| Setup shown in the crate at | `src/platforms/bedrock/mod.rs` | `src/platforms/bedrock_mantle/mod.rs` |

**First row.** The rule applies to any model offered on `bedrock-runtime` only. Claude Opus 5.6 is such a model, which rules out `bedrock_mantle` for it.

**Second row.** Claude 4.6 and earlier models on Bedrock need the version header added to the call with `.header(...)`. Pinning an older Rust release is not an alternative, because there is none to pin. The value depends on the module in use:

```rust
// added to the call
.header("anthropic-version", "bedrock-2023-05-31")
// added to the call when using bedrock_mantle
.header("anthropic-version", "2023-06-01")
```

**Third row.** The general pattern is `src/platforms/<module>/mod.rs`, and it holds for the other supported platforms as well. After installation the crate's source sits under `~/.cargo/registry/src/`, so the setup for the installed version of this beta SDK can be read locally.